Access governed by AWS IAM, usage charges billed by AWS, and operation handled by AWS together describe one way of running Anthropic's managed agents. An engineer who needs to grant a colleague access in this setup works in IAM. The offering is Claude Managed Agents for Amazon Bedrock, and Anthropic announced its launch on December 1, 2026 with beta status.